**The Claude mobile app and long Claude Science jobs**

The Claude mobile app can report on a long Claude Science job running on a machine you connected, such as a server, lab machine, or cluster. Start the job, then later open that same chat on your phone and ask Claude how the job is going. Confirm it's you or sign in again if the app asks. A remote control connection needs the machine to stay connected, so on Linux answer yes when setup asks to keep it running. An SSH connection needs your computer awake with the Claude desktop app open.